A purchasing assistant checks order statuses on several supplier websites each morning. Every site needs her username and password, so she signs in, takes notes by hand, and then pastes them into a conversation with Claude to get a tidy overview. She would like Claude to visit those pages itself.

Claude Cowork can do that when Claude in Chrome is connected. With that connection, Cowork navigates her logged-in browser and opens pages as her, including vendor portals, internal dashboards and forms behind a login. Claude Chat does not have this ability. She connects Claude in Chrome, selects Cowork in the mode picker on the home page, and asks for an overview of open orders across the supplier portals. Claude's actions appear in the sidebar, and she can interrupt or redirect at any point.